**One service uses the Messages API, another uses Managed Agents. Can a single platform trace both?**

*We'd like one vendor setup and Anthropic SDK spans from both services, whichever Claude model each one calls.*

Three platforms fit: the Claude API, Claude Platform on AWS, and Claude Models on Google Cloud (Anthropic managed). On each of them, OpenTelemetry tracing in the Anthropic SDK is available for the Messages API and for Managed Agents, and both are covered on all models. SDK tracing means that the SDK emits spans in your application and your OpenTelemetry exporter sends them on. For the Managed Agents service, those spans describe the requests that your code sends, plus the session tool runner's tools in Python, TypeScript, and Go. The agent's own work in the session, such as model requests, falls under API tracing.